**How does Claude Code treat `modelSettings` when several of my settings files define it? Is it a plain merge, like permission rules?**

It isn't. For an ordinary list key such as `permissions.allow`, Claude Code combines the entries from every settings file that sets it. `modelSettings` holds per-model entries, and it is one of four keys with a rule of its own, along with `fallbackModel`, `modelPicker`, and `availableModels`.

Claude Code resolves `modelSettings` one model at a time, and it does so together with the `effortLevel` setting. When you want to know which file's value applies, ask the question for a single model and look at both keys, `modelSettings` and `effortLevel`, across your settings files.